Eval case structure for a Claude app is not fixed by any schema. The one requirement is that a case carries everything consumed by the entry point, the function, endpoint or script being tested. Often a plain prompt string is enough. Other flows need a prompt together with a PDF, a user profile, a conversation prefix, or a path to a docker image for an agentic environment.